An HR coordinator made a Claude plugin for writing job descriptions and thinks every hiring manager should have it without hunting for it. Her Enterprise organization checks members' plugins before they reach the library, and she wonders how to tell the reviewer what she has in mind.

The submission itself carries that request. When an organization's **Publishing** setting is **Requires review**, selecting **Publish to org** submits the plugin for review, and the member proposes how it installs for members. The three choices are **Available to install**, **Installed by default**, and **Required**.

Her choice is a proposal only. The reviewer sees it and can change it before approving, so she might propose **Installed by default** and see it approved as **Available to install**. The same flow applies on a Team plan set to **Requires review**.